A task breakdown lists every job that Claude should be able to perform in a customer support chatbot, and it is drawn up before building begins. It is needed because one customer interaction wraps together several different tasks, ranging from question answering to information retrieval to taking action on requests. Anthropic's customer support agent guide explains that having the full list ensures a team can prompt Claude for each task and evaluate it on each task.